# How the Model Context Protocol adopted pull request-based proposals

The Model Context Protocol (MCP) once handled its proposals, called SEPs, as GitHub Issues. SEP-1850, created on 2025-11-20, replaced that process with markdown files in the `seps/` directory of the specification repository. All eight MCP Core Maintainer votes in the Discord poll were in favor, with none against and none absent. The proposal now has Final status and remains as a historical record of the accepted design.

Its model was the practice of Python Enhancement Proposals (PEPs) and similar standards bodies. A proposal kept as a file gains Git's version control and a readable history of changes, passes through normal code review, accepts work from several contributors and lives beside the specification. SEP-1850 identified no new security considerations beyond the usual review of pull requests.

Status appears in two places under this workflow. The `Status` field in the markdown file is canonical and is versioned with the proposal. The sponsor, a Core Maintainer or Maintainer who champions the SEP, must also apply a matching pull request label such as `draft`, `in-review`, `accepted` or `final`, and the two should stay in sync.

Earlier work was left intact. SEPs written as issues remain valid and need no migration, and old issue links still work. Maintainers may copy historical SEPs into `seps/` for the archive if they choose, while new SEPs should refer to file locations there.

Pull request #1850 was the reference implementation. It wrote the canonical instructions into both `docs/community/sep-guidelines.mdx` and `seps/README.md`, and the SEP-1850 document doubles as a sample of the format.